# How many CMEK keys do you need? A decision guide

With customer-managed encryption keys (CMEK), a key that you control protects the data Anthropic stores for you. The reach of a single key differs by product, so start by identifying which product you use.

**You use Claude Platform, Claude Platform on AWS, or Claude Models on Google Cloud (Anthropic managed).** The unit of protection is the workspace. A key protects a workspace, and the same key can serve several of them, so three workspaces do not require three keys.

**You use Claude Enterprise.** The unit of protection is the entire organization, and the organization is limited to one key. A plan that assigns different keys to different departments within one Claude Enterprise organization does not fit this limit.

**You want one key for more than one organization.** On Claude Platform and Claude Enterprise, a key can be shared between organizations as long as it carries the Anthropic organization ID of each one. That ID is what binds a key to an organization. It is recorded in a key policy condition, a label, or a tag, depending on your key management service.

**Your key is in AWS KMS and its policy should list workspaces.** The policy can name them by compartment ID, which is the UUID that Anthropic assigns to each workspace for encryption. The workspace ID beginning with `wrkspc_` is a different identifier and does not belong in that place.